**Q: Our customer still hasn't answered two of our questions, so the bid recommendation is marked provisional. I believe claude-for-manufacturing will let us quote anyway as long as the estimator approves. Have I got that right?**

You have. In the claude-for-manufacturing plugin's intake form contract, a recommendation made while questions are open is scored on what is known and flagged like this:

```yaml
recommendation: bid
recommendation_provisional: true
```

When `recommendation_provisional` is true, the `quote-build` skill quotes if the estimator says to. There is one further requirement: it records on the quote which answers were still outstanding, because those answers are the assumptions the price rests on.